**MCP already had SEP guidelines and SDK tiers. Why did anyone need a release cycle proposal on top of that?**

SEP-3398, accepted on 2026-10-14, addressed two gaps in the Model Context Protocol's process. The guidelines for SEPs (MCP proposals) defined sponsorship, review, acceptance, and finalization, but did not connect those stages to a recurring release calendar. The SDK tiering policy expected Tier 1 SDK support before a specification release, yet timelines were agreed separately for each release. Explicit milestones let contributors know when priorities are set, when proposals can receive a decision, and when implementations must be ready. They also account for Core Maintainers' limited review capacity and the time that Working Groups and SDK maintainers need to develop proposals, test implementations, and resolve ambiguities.